**Hit our latency target halfway through the Claude API search. Is that the same as me calling a stop?**

They differ. A measured latency search on an eval ends in one of four cases:

- The plan is done: every lever measured, the sweep and combinations run.
- The latency target is met.
- Budget or time is down to what was held back.
- The person who approved the search says stop.

Meeting the target belongs to the first three, where the closing stages still run, from choosing the two results through the final re-run. You'd be asked whether to go on, with "stop here" recommended; an unattended search stops searching. An explicit stop is different: nothing more is billed, and the report gives what stands.